**Q: My company signed a BAA directly with Anthropic. Does that unlock Enterprise Frontier Safeguards for health data on Google Cloud?**

It works the other way around. If your company has a Business Associate Agreement (BAA) with Anthropic, Enterprise Frontier Safeguards (EFS, in beta) is not currently available for your organization on Claude models on Google Cloud (Google managed).

A separate rule covers the data itself: do not use EFS for traffic that includes protected health information (PHI). A BAA with your cloud provider doesn't lift that restriction. So neither agreement opens a path for PHI. The Anthropic BAA makes EFS unavailable to your organization on this platform for now, and the cloud provider BAA leaves PHI traffic off limits.